**What risks does the attorney brief in `/written-consent` actually name, and what am I supposed to ask?**

The brief that the corporate-legal `/written-consent` skill (from Anthropic's claude-for-legal repository) gives a non-lawyer who has not yet consulted an attorney names four ways a written consent can go wrong: the consent is invalid, there is a breach of fiduciary duty, a signature is defective, or a conflict is not properly handled. It then suggests three questions to put to the attorney. Is a written consent the right vehicle for this action? Are any recitals, the background WHEREAS statements, missing? Do the charter or bylaws permit acting by consent for this action?